**Worked example: a UK business using the Small Business plugin**

Suppose a UK business that invoices in GBP has Xero connected to Anthropic's Small Business plugin. This is how the plugin's currency and locale rule shapes the output.

*Finding the locale.* With a ledger connector live, a skill reads the organisation record before asking the owner anything. For Xero that means `get_organisation_info` and `get_organisation_financial_year`. Equivalent calls are QuickBooks `company_info`, MYOB `myob_get_financial_year_dates`, NetSuite `ns_getSubsidiaries` and Zoho Books `get_organization`. The owner is asked only for what the connector leaves out.

*Writing amounts.* A total reads `GBP 1,240`, never with a bare `£`, and a shortened figure reads `GBP 43k`. In a spreadsheet the number format is `"GBP "#,##0.00`, with negative values still in red.

*A foreign payout.* Amounts are emitted in the stored `Currency`, here GBP. If Stripe settles a payout in EUR, the skill shows it in EUR, names that settlement currency and makes no silent conversion.

*Writing dates.* Prose follows the owner's country convention, so the report says "14 March" where a US business would see "March 14." Any date in a filename stays ISO `YYYY-MM-DD`.

*A tax request.* The owner asks for a quarterly tax estimate. The skill checks `Country` first and finds it does not match the US path. It says so in one line, says what it can still do and stops the country-specific math: "The quarterly estimate and 1099 paths are built for US federal tax. Your books are in the UK, so I'll hand your accountant the closed-books packet instead of a US estimate." Running the US calculation and calling it an estimate is forbidden, since a wrong tax number with a confident label is the failure the rule exists to prevent.